**Fixing a mistake in an agent's saved notes**

An agent might save a customer's budget or size incorrectly, and later sessions that attach the same memory store would read the wrong note. Claude Managed Agents, where memory stores are in public beta, lets the application repair the file directly, for example after a human reviewer spots the error. History can be checked first with `client.beta.memory_stores.memory_versions.list(...)`. The correction itself, in the Anthropic Python SDK, is made with the `update` method of `memories`:

```python
client.beta.memory_stores.memories.update(...)  # correct the file
```